**I've worked with plenty of scored lead lists. How does lead-finder score and arrange its XLSX, and will the scores be real numbers?**

Three component scores appear in the XLSX prospect list from the lead-finder skill in Anthropic's Small Business plugin: Fit score, Signal score and Reachability score. Each runs from 0 to 10, and a Total score column follows them. The skill's output template gives Claude three formatting instructions for the sheet. The header row is frozen, the rows are sorted by total score in descending order so the highest total comes first, and scores are formatted as numbers, not text.